Writing her own glue between the gateway and the policy checker, a tooling engineer finds that every agent request for more access ends up waiting for a human.

The openshell-policy reference in anthropics/claude-quickstarts found why this can happen on NVIDIA OpenShell 0.1.2. A rule sent by the gateway carries both `port` and `ports`. OpenShell's prover, the solver that checks a policy against its boundary, reads such a rule as having no unambiguous port. It then answers `unsupported` for every candidate policy, which would leave every proposal for a person to decide.

The reference's `agentpolicy` tool handles this in two ways. It emits only one of the two forms, and it refuses a rule whose two fields disagree. Custom tooling that passes gateway rules to the 0.1.2 prover needs similar handling.